**Controlled Unclassified Information (CUI) and Claude**

Controlled Unclassified Information, abbreviated CUI, can for the most part be handled with Claude in a FedRAMP High environment, according to Anthropic. FedRAMP is a certification for cloud services. Anthropic names three ways to reach such an environment: Claude for Government (its FedRAMP High offering), Amazon Bedrock, and Google Cloud Vertex AI. The statement covers most CUI rather than all of it. On the cloud side, the FedRAMP High options are Bedrock in AWS GovCloud and Vertex AI with Assured Workloads.